**Is refreshing the viewer tab safe? What about coming back after a coffee?**

*I use `ant beta:sessions connect` with `--web --no-browser` to view Claude Managed Agents sessions, and I'm unsure how long the printed link lasts.*

Two limits apply to the URL that the `ant` CLI prints for the browser session viewer. It can be opened once, and that has to happen within 2 minutes of it being printed. So paste it before the coffee break, or you'll need a new one.

Refreshing is fine: reloading the tab where you opened the viewer works. Opening the viewer anywhere else, such as a second tab or a different browser, means running the command again to get a fresh URL.